After a year of use, the team notes at Oskar's six-person fintech shop need cleaning. One deployment tip is outdated, a pending item no longer matters, two engineers disagree about a timeout value, and one note should be gone permanently. Oskar, the site reliability engineer, wonders how many separate steps the cleanup calls for.

In KoalaFix, a connector in the Claude marketplace that gives a software team one shared memory, all of these go through the `settle` tool. It can retire a note, dismiss an item, undo, resolve a disagreement, or erase a note for good. Oskar can retire the outdated deployment tip, dismiss the item that no longer matters, and resolve the disagreement over the timeout. For the note he wants removed permanently, he uses erase, which KoalaFix's listing describes as "for good."